A Canopy user who wants to retire a project has a reversible option, archiving, and an irreversible one, deletion, which must be confirmed before it happens. The project's data can also be exported as JSON from the same place. All three actions sit in the "danger zone" of project settings, as laid out in the build plan for Canopy, the JIRA-like app specified in Anthropic's archived GitHub repository anthropics/riv2025-long-horizon-coding-agent-demo.